A release manager at a small software company keeps a spreadsheet of every outside component her team touches. An engineer has started working from Anthropic's GitHub repository anthropics/skills, and she wants to record the exact version, license and copyright holders of one component named in it.

The repository's `THIRD_PARTY_NOTICES.md` file answers this. It gives attribution notices for third-party software that may be contained in portions of the product, grouped by license. Under the heading for the MIT-CMU License (HPND), it lists one component: Pillow 11.3.0.

Three copyright lines go into her spreadsheet row. Secret Labs AB holds copyright for 1997-2011, Fredrik Lundh and contributors for 1995-2011, and Jeffrey A. Clark and contributors for 2010. The license text is reproduced directly below that entry, so she can copy it from the same file.